**Clearing thinking and keeping memory on a filesystem with Python**

To clear thinking as part of context management, a Python developer relies on a capability that Anthropic's SDK added on 2025-10-28 in release 0.72.0. It built on the context management features that had shipped a month earlier, on 2025-09-29, in 0.69.0. For memory tools that work with a filesystem, the relevant date is 2026-03-18, when release 0.86.0 introduced support for filesystem memory tools.